**After a problem with our customer-managed key is fixed, do I have to switch the organization webhook endpoints back on?**

No. In organization webhooks (beta on the Claude API), endpoints that depend on your default workspace's customer-managed encryption key stay enabled while Anthropic can't use the key, and deliveries resume once it can.

The gap in events is what needs your attention. Anthropic drops the events it couldn't deliver during that time and doesn't send them later, nor does it notify you of a dropped event. Once the key works again, catch up: check that each endpoint's `state` is `enabled`, then check the resources behind the events you use. For encryption key events, list your keys and validate each one. For customer-owned storage events, list your buckets and look at each bucket that the daily check covers.